**Q: Which slash commands come with the Commit Commands plugin?**

There are three in Commit Commands, the git workflow plugin in the Claude marketplace. Each is a short instruction that starts with a slash:

```
/commit
/commit-push-pr
/clean_gone
```

The first, `/commit`, stages changes and commits them with an AI-generated message. The second, `/commit-push-pr`, commits, pushes to a feature branch and opens a pull request. The third, `/clean_gone`, clears out local branches that were deleted from the remote repository. Pay attention to the spelling: `/commit-push-pr` is written with hyphens, while `/clean_gone` uses an underscore.